Office.js and Microsoft Graph are the two routes by which the Claude for Outlook add-in reaches a mailbox. Office.js supplies the email or calendar event that is currently open. Microsoft Graph handles whatever spans the mailbox or calendar, including thread retrieval, search, free/busy lookups, and move or flag operations. Every Graph call runs in the user's browser. The Graph access token remains in the browser's MSAL cache, and it is never sent to Anthropic.